**Q: "Done with X" in the productivity plugin: what changes in the file?**

When a user says "done with X" or "finished X", the task-management skill in Anthropic's productivity plugin gives Claude five steps to carry out in `TASKS.md`, the shared task list:

1. Find the task.
2. Change `[ ]` to `[x]`.
3. Add strikethrough, written as `~~task~~`.
4. Add the completion date.
5. Move the task to the Done section.

The finished line follows the skill's format for completed tasks:

```markdown
- [x] ~~Task~~ (date)
```

The task is therefore kept under `## Done` with its completion date and is not deleted at the moment you finish it.